An assistant for a camera brand's owners needs the manuals site, the firmware site and the main storefront, all under one company name. The developer reaches for a star pattern, `*.example.com`, and Claude Managed Agents refuses the agent with a 400 `invalid_request_error`.

Wildcards are not accepted in `allowed_domains` or `blocked_domains` for the `web_search` and `web_fetch` tools. They are also unnecessary, because a listed domain covers itself and its subdomains:

```json
{
  "type": "web_fetch",
  "name": "web_fetch",
  "enabled": true,
  "allowed_domains": ["example.com"]
}
```

This one entry covers `example.com`, `docs.example.com` and `www.example.com`, since `www.` is an ordinary subdomain.

Coverage runs downward only. Had the developer listed `docs.example.com` instead, the agent could reach neither the parent `example.com` nor the sibling `api.example.com`, and a `web_fetch` call to either would return an error result naming `url_not_allowed`.